Suppose a research agent on Claude Managed Agents (beta) has no listed delegates and no advisor model, yet must cross-check many sources. It can still fan the job out, because neither a roster (`subagents.predefined_agents`) nor an advisor is a prerequisite for dynamic workflows, in which the agent writes a program that runs many agents in phases. Staffing for such a run comes from two places: agents the workflow defines itself, and existing agents named in `workflows.predefined_agents`. Roster members are not among them unless that second list names them too. Amazon Bedrock lacks the `multiagent_20261001` type that workflows need.